Why would an upload succeed from a developer's laptop that connects straight to the server, then fail from the artists' studio? A comic-book publisher hits this puzzle when illustrators send page art for an agent to review. The studio's traffic passes through a proxy that was tuned for short, small requests, and the studio's connection is sluggish.

The publisher runs a self-hosted Claude Managed Agents server and uses its Files API, a preview feature that stores an uploaded image or document so that messages can reference it by ID. These uploads can be big, and they can take a long time, so any proxy in front of the server must tolerate both on `POST /v1/files`. That means permitting 500 MB bodies and 50-minute requests, disabling buffering, and raising the idle timeout above 10 minutes. Fixing only the size limit leaves slow transfers exposed to the time limits.